**Are `session.idled` and `session.status_idled` the same webhook event?**

*I've seen both names in Claude API webhook material and figured one was a typo for the other. Can I treat them as one string?*

They are two separate event types, each with its own data object: `BetaWebhookSessionIdledEventData` for `session.idled` and `BetaWebhookSessionStatusIdledEventData` for `session.status_idled`. An exact match on one name will not catch the other. The second is part of the session status family in the Claude API's beta webhooks, which has four members: `session.status_rescheduled`, `session.status_run_started`, `session.status_idled` and `session.status_terminated`. All of them carry `session_id`. This Python check selects only the status family:

```python
data = payload["data"]
if data["type"].startswith("session.status_"):
    print(data["type"], data["session_id"])
```